Mid-conversation switching, which means replacing the Claude model partway through an ongoing exchange, carries penalties that a switch between conversations avoids. The prompt cache cold-starts on the new model. Where the new model cannot read the thinking blocks that the old model produced, the conversation runs on without that reasoning. An application that steps down to a cheaper tier, or upgrades to a newer model, should apply the change when a new conversation begins and leave conversations in progress on their original model.